A computational biologist is choosing which AI model to trial in her group. General coding or trivia scores tell her little, because her work involves cell-level gene expression data and protein structures. She wants to know whether a vendor reports progress on biology tests specifically.

Anthropic makes such a claim for Claude Opus 4.8 on its Claude for Life Science Teams page. It says that with Opus 4.8, Claude shows notable improvements in biology benchmarks, and it names three: BioPipelineBench, single-cell RNA analysis and structural biology. The list is introduced with "including," so these are examples. The claim sits beside Anthropic's description of Claude as built for scientific complexity, covering the analysis of genomic data, the synthesis of hundreds of papers and the design of experiments. Two of the named areas match her group's work directly.